Six months have passed since a construction company told its project managers to keep their records for a lawsuit. The legal operations lead asks whether the reminder will simply go out on the due date.

No reminder leaves unreviewed. The `legal-hold` skill in the litigation-legal plugin of Anthropic's claude-for-legal repository does not auto-refresh a hold without review. A refresh reaffirms the hold, on a default cadence of 6 months that is adjustable per matter and tracked as `next_refresh` in `_log.yaml`. Even when that date comes up, the user reviews scope changes before the refresh notice goes out.

Things can shift between notices: new topics surface in discovery, and new custodians or systems appear. With `--refresh`, the skill captures those changes, drafts the next version of the notice, and shows the draft and log diff for confirmation before writing.